**Custom retention periods and Claude artifacts**

A custom data retention period on a Claude Enterprise plan can apply to artifacts, including projects and design systems moved from standalone Claude Design. An artifact that nobody opens for that length of time can be permanently deleted. For a moved project or design system, the count begins on the day of the move and starts over whenever someone opens or edits the artifact.